# Questions and answers: Claude memory on Team and Enterprise plans

**Can people on Team and Enterprise plans import memory from another AI provider?**
Yes. Claude supports memory imports on Team and Enterprise, as well as on Free, Pro, Max, and Ultra. The feature is available on the web and in Claude Desktop. It is experimental, and Claude may not always incorporate imported memories successfully.

**Does every organization have the same memory features?**
No. Claude has an improved experience for memory from chats, known as the new memory experience, and all six plans offer it. A small number of Team and Enterprise organizations remain on the earlier version, the legacy memory experience.

**How can I tell which one my account uses?**
The labels in Settings identify it.

| What you see | Experience |
|---|---|
| **Settings > Memory** | New |
| **Memory from chats** in **Settings > Your Claude** (updated Settings layout) | New |
| **Memory** in **Settings > Capabilities** | Legacy |
| **Generate memory from chat history** (updated Settings layout) | Legacy |

**I have the new experience. How do I keep a backup of my Claude memory?**
Bring the memory on screen, copy it, and paste it into a local file on your computer. To display it, select "Manage" next to **Your memory** in **Settings > Your Claude**, or open **Settings > Memory** in the older layout. Asking Claude in a chat to "Write out your memories of me verbatim, exactly as they appear in your memory." gives you text to copy as well. The saved file can serve as a backup or be brought to another AI service.